**I ran `claude rm` on a background session, but the session and its worktree are still there and my WorktreeRemove hook never ran. What gives?**

Most likely the worktree still holds files. When you delete a Claude Code background session whose hook-created worktree contains files, the `WorktreeRemove` hook runs only if you confirm the delete in agent view. For that kind of worktree, `claude rm` leaves both the session and the worktree in place.

A path check also applies to background-session deletes. Before it runs the hook, Claude Code verifies the stored worktree path and refuses it if the path is a symlink or goes through a symlink below the repository root.